Archiving or deleting a running Managed Agents session on Claude Models on Google Cloud (Anthropic managed) takes two stages: bring it to `idle`, then archive or delete it. Withdrawing the creator's access will not accomplish the first stage, since this platform does not check access mid-run. The way to halt the session is to send it one event on its own, `user.interrupt`.